**Q: I heard that the Agent SDK workshop has an agent that writes finished postmortems after an incident. Is that true?**

Only partly. The Postmortem assistant in Anthropic's Agent SDK workshop (anthropics/agent-sdk-workshop) is a one-line idea for an agent that you build, and its stated job is narrower: given an incident, it drafts the postmortem skeleton.

The idea works with the workshop's existing tool library. It is mapped to three tool categories, `ops`, `knowledge` and `memory`, and to two sub-agents, `researcher` and `writer`. QBR prep uses those same two sub-agents, but it has `support` where the Postmortem assistant has `ops`.